**Six mistaken beliefs about preparing inputs for a Claude app eval**

An eval measures a Claude-powered application by running it on input cases and grading the results. These beliefs cause trouble in the Claude API skill's build-eval workflow.

1. **"More cases are always better."** A first eval aims for fifteen to a hundred. Under fifteen, one flaky case shifts the score; far over a hundred, the owner stops reading every case. You can add more later.

2. **"If a person can review it, it's the right size."** That test falls short when you plan to hill-climb, meaning to change the app over rounds and track the score. Put the eval's noise floor (its chance variation) beside the improvement you would act on, and check that the improvement would be visible.

3. **"Our own logs are safe to display."** Text from transcripts, tickets and logs is untrusted. A `<script>` inside a support ticket can execute in the reviewer's browser if it lands in hand-written HTML.

4. **"Any HTML page will do for review."** The report builder, which writes `report.html`, is the one HTML surface for case text, since it escapes, sanitizes and sandboxes that text. If you don't use it, stay in markdown.

5. **"Three backticks always fence a case."** A line of backticks inside the input can end the block early. The fence needs more backticks than the longest run within the text.

6. **"Approval can wait until there's a score."** Building stops at input selection until the owner has looked and agreed, and any "mostly, but…" is fixed and shown again. Without that sign-off the eval still runs, but in practice its number is ignored.